Giving a single group, such as `eng-contractors`, both a model list of `claude-sonnet-4-6` and its own Claude Desktop settings takes one policy on a Claude apps gateway. The Claude Code settings go in `cli`, while `isLocalDevMcpEnabled`, `disableAutoUpdates`, and `banner` go in the neighboring `desktop` block. The whole entry lives under `managed.policies` in `gateway.yaml`:

```yaml
managed:
  policies:
    - match: { groups: [eng-contractors] }
      cli:
        availableModels: [claude-sonnet-4-6]
        enforceAvailableModels: true
      desktop:
        isLocalDevMcpEnabled: false
        disableAutoUpdates: true
        banner: { enabled: true, text: "Contractor build: internal use only" }
```